Priya runs the website for a chain of independent bookshops and wants an AI assistant to be able to look up stock levels. She writes TypeScript, has no existing server code, and wonders which library generation to start from.

The mcp-builder skill in Anthropic's anthropics/skills GitHub repository includes a Node/TypeScript guide for building MCP (Model Context Protocol) servers. The guide targets v2 of the MCP TypeScript SDK, published as `@modelcontextprotocol/server`, and calls v2 the current stable release. A fresh project like Priya's starts there.

The advice changes for a project that already depends on the v1 package, `@modelcontextprotocol/sdk`. In that case the guide says to follow its separate v1 guide, or to migrate the project to v2 first. Checking package.json for either package name tells a developer which path applies.